In a code review for a beekeeping logbook app, a teammate spots a Claude API key pasted into `config.ts` and handed to the client from there. The author explains that she saw no other way to make it run on her machine.

The Claude API TypeScript SDK needs no key in the code. Constructing the client without arguments makes it resolve credentials from the environment, using `ANTHROPIC_API_KEY`, or `ANTHROPIC_AUTH_TOKEN`, or a profile created by `ant auth login`:

```typescript
import Anthropic from "@anthropic-ai/sdk";

const client = new Anthropic();
```

For local development this is the preferred form, so she can delete the constant and set one of those variables or log in. The constructor also has an `apiKey` option, written `new Anthropic({ apiKey: "your-api-key" })`, but it is reserved for situations where one specific key has to be injected. Hardcoding a key is what to avoid in either case.